**Capacity planning question. Our self-hosted Claude Managed Agents servers keep sitting just under the ceiling for concurrent workflow agents. What hardware should I request from the infrastructure team?**

Ask for 4 vCPUs and 8 GiB of memory for each server. If you use the Files API, add 1 GiB, which brings each server to 9 GiB.

That sizing is for your situation: runs of dynamic workflows (the beta feature where an agent's script starts many agents in the background) that often approach 128 workflow agents at once. A server runs up to that many with the default `scheduler.max_concurrent_turns`, on top of its 128 other turns. On Kubernetes, the amounts go under `server.resources` in the server values file. On Docker Compose, you size the host.